Only eligible customers may receive access to supported Covered Models under Legacy zero data retention (Legacy ZDR) when the product lets them prompt Claude and get open-ended answers. Covered Models are the models that require data retention, and a product of this kind is a promptable offering. Its maker can't ask Anthropic for the access without terms. Two things have to happen first: approval of the Enterprise Frontier Safeguards (beta) application, and an organization set to **Customer use**. At that point the Verification Portal offers what the company needs to accept, the separate terms.